`mcp.whenever.dev` is the address that one connector in the Claude marketplace connects to. The connector in question is named Whenever, and it is the one connector included in a plugin for building and managing Whenever workflow automations from Claude. That plugin carries the same name as its connector: Whenever.